**Worked example: using `/claude-api` to move a Claude Opus 5.5 project to Claude Opus 5.6**

A developer maintains a project that calls the Messages API on the Claude API with the model ID `claude-opus-5-5`. She knows that swapping the ID alone can lead to 400 errors on Claude Opus 5.6, so she asks Claude for a report before allowing edits:

```text
/claude-api list what breaks moving to claude-opus-5-6. Don't edit code.
```

This prompt checks what would break and tells Claude to leave the code alone. While reviewing, she keeps the Opus 5.5 starting point in mind. Claude Opus 5.6 is priced identically, and her existing settings for thinking and tool choice carry over. Her first two questions are about the data retention requirement of Claude Opus 5.6 and about whether any of her code edits earlier turns.

Next she asks Claude to perform the migration:

```text
/claude-api migrate this project to claude-opus-5-6
```

The project refers to models through SDK constants, so she updates to the latest SDK version, which is how the Claude Opus 5.6 constant becomes available. Had the update stayed within her major version, that would finish the SDK step. In her case the latest release is a new major version, which means she also migrates to API version `2026-10-21`.

A teammate asks whether the same plan covers an agent on Claude Managed Agents. It doesn't: moving such an agent to a new model follows separate steps.